**Telling the user what is about to happen**

Someone who asks about San Francisco's weather and time may first see "I'll help you check the current weather and time in San Francisco." A line like that makes Claude's action clear to the user and keeps the interaction conversational. In the Messages API it shares an assistant message with the tool call that follows:

```json
{"type": "tool_use", "id": "toolu_01A09q90qw90lq917835lq9", "name": "get_weather", "input": {"location": "San Francisco, CA"}}
```

Such commentary is common but not promised, and a forced call (`tool_choice` type `any` or `tool`, accepted by Claude Opus 5) has none. When present, it is a `text` block placed ahead of the `tool_use` block.